# Troubleshooting: "The managed settings file we deployed isn't applying" in Claude Code

**Symptom.** An administrator placed an organization policy (managed settings) on a developer's machine, but Claude Code behaves as if another policy were in charge.

**Where to look.** Have the developer run `/status` inside the Claude Code CLI in a terminal. A screenshot from the Claude Desktop Code tab is not enough, since the card shown there omits the `Setting sources` line that names the selected managed source.

**The source is under `Skipped sources`.** It reached the machine, but Claude Code selected a different managed source. This line requires v2.1.242 or later.

**The source is under `Partly applied sources`.** The developer is signed in to an Enterprise Admin Console organization, and some of the source's settings apply alongside the organization's. This line requires v2.1.336 or later.

**`Setting sources` ends in `, merged`.** A value such as `(remote + file, merged)` means the organization composes every managed source, and the listed sources were merged into the policy (v2.1.242 or later). The list is not exhaustive for environment variables: a lower source can supply `env` variables without being named.

**No line mentions the source (v2.1.242 or later).** For a file or MDM policy, verify two things: that it is at the location for the OS, and that it contains a policy key. The `managed-settings.json` paths are:

- macOS: `/Library/Application Support/ClaudeCode/managed-settings.json`
- Linux and WSL: `/etc/claude-code/managed-settings.json`
- Windows: `C:\Program Files\ClaudeCode\managed-settings.json`

If the missing source is server-managed settings, run `claude doctor` in a shell on that machine to see the fetch outcome, which requires v2.1.248 or later.